# Worked Example: Reviewing a Draft Before Delivery

Suppose the initiating-coverage skill, from the equity-research plugin in Anthropic's anthropics/financial-services repository, has produced a draft report that opens coverage of a company. The figures below are hypothetical, and the rules are those of the skill's quality checklist.

**Files.** A DOCX report exists, but there is no workbook. The checklist labels this "MISSING DELIVERABLE" and bars delivery. Both files are needed, named `[Company]_Initiation_Report_[Date].docx` and `[Company]_Financial_Model_[Date].xlsx`.

**Counts.** The draft has 33 pages, 11,200 words and 14 comprehensive tables, clearing the minimums of 30 pages, 10,000 words and 12 tables. Its 22 embedded charts fall below the minimum of 25, which earns "INCOMPLETE". Two more charts exist only as text descriptions with no PNG/JPG file, a "MAJOR FAILURE".

**Chart types.** Revenue by geography is correctly a stacked bar, and the valuation football field is correctly a horizontal bar chart. Revenue by product is drawn as lines and has to become a stacked area chart. The DCF (discounted cash flow) sensitivity needs to be a 2-way heat map with color coding.

**Company Overview.** Description, history and milestones, products/services detail and competitive landscape are present. The two bios of 150 words are short of the requirement, which is 300-400 words each for 3-4 executives.

**Links.** An SEC filing shown as a raw URL must become a clickable link to the EDGAR viewer. Transcripts link to Seeking Alpha or company investor relations (IR), press releases to the IR page, presentations to PDF URLs, and industry reports are linked when public. A FactSet citation gains "(subscription required)". Then 3-5 links are tested with Ctrl+Click.